Whether a lawyer receives a curated, working pack or the raw registries plus the `/legal-builder-hub:skills-qa` framework depends on how they like to work with tools. The curated pack goes to just-make-it-work users, who want things to function out of the box. The registries and framework go to builders, the people who write skills themselves. A third level, tinkerer, describes someone who edits installed skills. These are the tooling-comfort choices in the cold-start interview of the Legal Builder Hub plugin from anthropics/claude-for-legal.